A wedding-planning app's founders agree to limit Claude access to their VPN, then get stuck on one question: if the VPN's address changes, how would anyone get in to correct the list?

IP allowlisting (in beta) blocks admins too, but it offers a way back. Anthropic recommends selecting the checkbox **Allow admins to access this settings page from any IP address** in the Claude Console. In claude.ai, for Claude Enterprise, the label is **Allow owners to access this settings page from any IP address**. With it selected, an admin (an owner in claude.ai) can fix the list from anywhere, and from an unlisted address can reach only the allowlist settings.

There is a cost. An attacker who compromises an admin's or owner's session could update the allowlist from a remote location. If the Compliance API is set up, its Activity Feed records allowlist changes for auditing.